**`download_failed`: what to put in `error`**

`download_failed` is a state change that a driver, the code you supply to operate the browser, reports for a failed download in the browser toolset (beta in Anthropic's Python and TypeScript SDKs). Write its `error` value as a fixed phrase, for example "the download failed". Don't copy an exception's text into it, since that text can contain the file path or the URL.